**Matching Claude Enterprise features to departments**

Engineers might need Claude Code, code execution, and Cowork along with chat. Researchers might need memory, projects, web search, and chat, while business staff get just projects, web search, and chat. A Claude Enterprise admin can reflect this by creating custom roles named "Engineering", "Research", and "Business" and assigning each department's group to the matching one. This structure is known as the department-based roles pattern.